**Order of settings on the Client authentication tab**

**Operator service account**, on the **Client authentication** tab of a Linked billing app in the Claude Console, has to be saved before the default workspace can be set. Select the service account there and click **Save**. A further setting then appears beneath it, **Default workspace for platform auth mode OAuth tokens**, which is the app's `connection_token_workspace_id` and offers a **Choose workspace** button. Linked billing is in beta on Claude Platform.